**What kinds of Android apps does the Zoom plugin for Claude sketch out for the Meeting SDK?**

It sketches three. The partner-built Zoom plugin, kept in Anthropic's anthropics/knowledge-work-plugins GitHub repository, is a Claude plugin for planning, building and debugging Zoom integrations. Its Android Meeting SDK skill includes a file of high-level scenarios covering a field-service meeting embed, a branded healthcare consult, and a training/coaching session app. In the first, a technician app embeds a meeting in the default UI. The second begins with the default UI and later phases in custom UI. The third relies on breakout rooms and in-meeting chat and tracks lifecycle events for attendance and session analytics.